Marketing, logistics and brewing operations should each get their own Google Cloud KMS key, according to a spreadsheet drawn up at a regional brewery that uses Claude Enterprise. The engineer behind it once set up keys workspace by workspace on Claude Platform and assumes the same layout applies.

It does not. Customer-managed encryption keys (CMEK) have a different scope in each product. On Claude Platform, a key is attached to a workspace. On Claude Enterprise, CMEK applies to the whole organization, and only one key can be added.

The brewery therefore picks a single key for everyone, and an Owner or Primary Owner adds it. That choice is final: the key can't be removed from the organization or replaced. If the key is deleted, Anthropic can't recover the data it protects.